**No-change requests in Claude Tag, and the secret exception**

A no-change request is one that leaves Claude Tag exactly as it was. The Activity Feed records nothing for such a request to the Claude Tag API, a beta for Claude Enterprise organizations. One exception exists: a request that sends a secret is not covered by this rule, so it can be recorded even though it changes nothing.